**Q: The draft is done and full of flags. What now?**

After producing a draft AI usage policy, the policy-starter skill in Anthropic's ai-governance-legal plugin closes with the decision tree from your practice profile, which lays out next steps. One common step is tuning the draft: you walk through the `[review]` flags marking choice points, resolve them with the attorney, and the skill re-runs with those decisions built in. Another is a stakeholder summary, a one-page version for the board or executive committee that explains what the policy does and what it doesn't do. These two lead the skill's list of the most common next steps.